"Now using credits" is the notification Claude shows once a request on a Pro, Max, or Ultra plan goes through on usage credits, the pay-as-you-go billing that applies after the plan's included limits are used up. Just before it appears, the earlier notification about approaching the usage limit may briefly remain visible. The subscriber has not been cut off, and the work continues.